# Upgrade checklist: unpinned marketplaces and Claude Desktop 19.9903.0

Administrators of Claude Desktop on 3P should review plugin marketplace entries before devices update to version 19.9903.0, because some entries that never installed anything automatically begin to do so.

**What changed.** In versions before 19.9903.0, certain entries with `installationPreference` set to `"auto_install"` or `"required"` behaved as `"available"` until they were pinned:

* a Git entry with no credential or a `url` entry on your organization's own server
* a `github` entry with no `ref` for one of Anthropic's four pin-optional marketplaces (`anthropics/knowledge-work-plugins`, `anthropics/financial-services`, `anthropics/claude-for-legal`, `anthropics/life-sciences`)

Any such entry still lacking a pin starts installing its plugins when a device updates.

**Look closely at gateway-hosted catalogs.** A `url` entry on the origin of your inference gateway or bootstrap server is affected too, provided that origin isn't on a public host. After the update, the whole marketplace installs, including plugins that `marketplace.json` never marked for installation.

**Choose an outcome for each entry.**

1. *Keep the plugins optional.* Change the entry's `installationPreference` to `"available"` before the update reaches devices.
2. *Install a single version.* Set the pin, which determines exactly what devices get. Put a full commit SHA in `ref` for a git marketplace, or set `manifestSha256` for a `url` marketplace.
3. *Install and keep following the marketplace.* Leave the entry unpinned. A git marketplace then follows the branch or tag in `ref`, or the default branch if there is no `ref`. In that case, whoever can change the marketplace or runs its server decides what runs on every device.